**Q: I read that Claude got government authorizations on Google Cloud, but what did Anthropic say agencies could actually do with them?**

In its April 2, 2025 announcement, Anthropic said that Claude's authorization for FedRAMP High and DoD Impact Level 2 (IL2) workloads on Google Cloud's Vertex AI let federal agencies build AI applications and workflows while maintaining compliance with stringent security standards. It also said agencies could support digital transformation initiatives with frontier AI capabilities. Anthropic listed both uses alongside access to the complete Claude model family, including Claude 3.7 Sonnet. FedRAMP here refers to the Federal Risk and Authorization Management Program, which standardizes security assessment for federal cloud services.